**Where a tunnel's name, domain and timestamps appear**

An identifier, a display name, a domain, creation and archive timestamps, and a type marker describe each tunnel in the sample 200 response of the Claude API's List Tunnels endpoint, `GET /v1/tunnels`. They appear as `id`, `display_name`, `domain`, `created_at`, `archived_at` and `type` (set to `"tunnel"`) inside `data`. The research-preview Tunnels API needs `anthropic-beta: mcp-tunnels-2026-06-22` and can change with no deprecation period.

```json
{
  "data": [
    {
      "id": "id",
      "archived_at": "2019-12-27T18:11:19.117Z",
      "created_at": "2019-12-27T18:11:19.117Z",
      "display_name": "display_name",
      "domain": "domain",
      "type": "tunnel"
    }
  ],
  "next_page": "next_page"
}
```